Before the Python examples on Claude's memory tool and context editing can run, their dependencies have to be installed, and the Claude Cookbook memory and context management notebook (May 22, 2025) offers two ways to do it. To take the package list from a file, run:

```python
%pip install -q -r requirements.txt
```

To name the packages yourself, run:

```python
%pip install -q anthropic python-dotenv ipykernel
```

Either command prepares the environment, so you only need one of them.